**Q: Plugin is in a subfolder, not the repo root. What goes in the Source step of the directory submission?**

On the **Source** step in the developer portal for Anthropic's directory, **Repository** accepts either the GitHub repository's URL or the short form `owner/repo`. Since your plugin isn't at the root, fill in **Plugin path (optional)** with the folder that holds `.claude-plugin/plugin.json`. That field is only needed for plugins outside the repository root.

There is a shortcut: paste a link to the folder on a branch into **Repository**, and the portal fills in the path and branch for you. Skip the shortcut if the branch name contains a slash. In that case, type the name in **Branch or tag** or enter `owner/repo@branch` in **Repository**.